Between jobs and watching every dollar, Chantal is on a prepaid phone plan. Claude showed her options for getting support during a hard night, and she held back because she feared a bill afterward.

Both kinds of crisis support that Claude points to are free. That covers crisis helplines, where a trained person talks with her by phone, text, or chat, and the safety plan from the nonprofit Koko, a short personal guide for moments when thoughts of suicide or self-harm come up. The one exception comes from her carrier, whose standard phone or texting rates and data usage may still apply even though the services charge nothing. Many helplines offer a choice of calling, texting, or online chat, so Chantal can check claude.findahelpline.com and pick a method that suits her phone plan.